Writing a skill and then scheduling it are the two steps that separate Levels 1, 2 and 3 in Anthropic's illustration of Claude Cowork adoption. In the scenario, a sales rep reaches Level 2 by converting her manual preparation for calls into a reusable skill. She gets to Level 3 by setting it to run ahead of each calendar event carrying the tag "external." Anthropic's guide "Deploying Claude across your organization" gives the skill the name `/call-prep`.